**How `redemption temporarily unavailable` differs from other token errors**

`fallback_credit_token: redemption temporarily unavailable` stands apart by its status. Other token errors in the fallback credit beta on Claude Platform are 400 `invalid_request_error` responses, while this one is a 529 `overloaded_error`. It means that the credit token, which a retry of a refused request carries to another model, can't be checked at the moment. Nothing in the request needs to change. Hold on to the token and send the same request again within the 5 minutes allowed.